**Is it two requests or one to change the model and drop the system prompt for a Managed Agents session? Using Python.**

One. Both changes fit in the `agent_with_overrides` object that you pass as `agent` to the Claude Managed Agents (beta) create call, together with the agent's `id`:

```python
trial = client.beta.sessions.create(
    agent={
        "type": "agent_with_overrides",
        "id": agent.id,
        "system": None,
        "model": {"id": "claude-sonnet-5-6"},
    },
    environment_id=environment.id,
)
print(trial.agent.model.id, trial.agent.system)
```

Python's `None` is the `null` that clears the agent's system prompt for this session, while the `model` value switches it to `claude-sonnet-5-6`. Leaving the `system` key out would keep the prompt instead. `None` doesn't work for `model`, which returns a 400 `agent_model_required` error. The new `model` object also doesn't inherit the agent's `effort` or `inference_geo`.